**Case study: three teams, three amounts of forward proxy work for an MCP tunnel**

Three teams each run, or plan to run, a Claude Enterprise MCP tunnel on a network with an HTTP forward proxy. In every case the setup component and the tunnel client can reach Anthropic through it, with or without TLS interception. None of the work below concerns `mcp-proxy`'s role as the stack's own proxy, which is separate.

**Shared groundwork.** All three need a proxy address that permits the stack's connections to Anthropic, a route for other outbound traffic such as image pulls, and, where the organization keeps an IP allowlist, an entry for the proxy's egress address.

**Team one: new Helm install, no interception.** They handle the proxy before starting the Helm setup. Without interception the list is short: set the address, configure the proxy, continue the deployment. Their `values.yaml` isn't written yet, so the address step is skipped for now.

**Team two: running Docker Compose stack, no interception, own server certificate.** They bring the existing `docker-compose.yaml` and `.env`, then add `HTTPS_PROXY: http://proxy.example.corp:3128` to the `environment` key that `tunnel-client` already has. Normally the `setup` service would get a new `environment` key with the same line, but this team deleted that service to use their own server certificate, so they skip it.

**Team three: failed Helm setup, intercepting proxy.** They keep the `values.yaml` from the failed run. Because they will build images for TLS interception, they gather more: Docker, cosign 3 or later, a container registry, their choice of certificate option, and the network team's copy of the proxy's root certificate authority (CA) certificate.